`HttpRequest.baseUrl()` keeps its `String` return type in the Claude Java SDK for API version `2026-10-21`, and the value is now never `null`. Two things changed on the `HttpRequest` builder as well: the `baseUrl(Optional<String>)` overload is removed, and `baseUrl(String)` stops accepting `null`. Pass a non-null string.

```java
HttpRequest request = HttpRequest.builder()
    .method(HttpMethod.GET)
    .baseUrl("https://api.anthropic.com")
    .build();
String baseUrl = request.baseUrl(); // never null
```